A hiking club's trail bot should read park bulletins that members link to. Its developer wrote the rules as prose in the system prompt: open at most five pages, cite them, keep downloads small. Nothing gets read at all, since the request declares no tools.

In the Messages API, page reading comes from the web fetch tool, enabled by adding a `web_fetch` entry to the request's `tools`. Settings such as `max_uses`, domain lists, `citations` and `max_content_tokens` belong on that same tool definition. In the Python SDK:

```python
client = anthropic.Anthropic()

response = client.messages.create(
    model="claude-opus-5-6",
    max_tokens=4096,
    messages=[
        {"role": "user", "content": "Summarize https://example.com/article"}
    ],
    tools=[
        {
            "type": "web_fetch_20250910",
            "name": "web_fetch",
            "max_uses": 5,
            "citations": {"enabled": True},
            "max_content_tokens": 25000,
        }
    ],
)
```

The three prose rules now map to three fields. Links should arrive in user messages, because a URL found only in the system prompt cannot be fetched.